**Distributing a Claude plugin beyond your organization**

An author who wants a Claude plugin to reach a broad audience outside the organization needs a route other than **Share**, which is limited to the organization's members, or **Publish to org**, which goes to the organization's library. The first step is to store the plugin as a folder in a Git repository. From that repository, the author can then distribute it through their own marketplace or through the directory.